**A teammate and I called the same Compliance API users endpoint. I got a 403 and she got a 400. Which of us misconfigured something?**

Possibly neither. If yours is a linked Claude Console organization with Enterprise Frontier Safeguards and the parent organization's Compliance API is off, endpoints such as those for users, groups, roles, chats, files, and projects all return an error. The status code depends on the credential. A Console Admin API key receives a 403, since that key type cannot carry the scopes those endpoints need. A key that does hold the right scopes receives a 400, "Compliance API not enabled". Only the Activity Feed, transparency log, Safety Cases and Safety Notices, and flagged-message endpoints work in that state.